Spending, token consumption, and current limits for the Claude API all became viewable in new parts of Anthropic's Developer Console on June 27, 2024. A developer who wanted usage and billing split by API keys, token count, or dollar amount opened the Usage and Cost tabs. One who wanted to see the API rate limits then in effect opened the Rate Limits tab.